Claude Academy's Org reports, which show an organization its members' course activity, leave out two kinds of courses. One is a course first added in another organization, which doesn't appear even if the learner finishes it after joining yours. The other is a course first added on a personal Claude account, which stays out until the learner moves it to your organization. After a move, the course keeps its original dates.